Failures from one eval run supply the idea for the next code edit, and a rerun of the same eval shows what the edit did. Repeating that sequence (run, read the failures, change the codebase, run again) is how a Claude-powered app gets improved against a fixed eval. The repetition ends when the score plateaus or when no budget remains. Each pass through the sequence is one round of eval hill-climbing, the loop of `/claude-api hillclimb`.